Uploading a new plugin version and choosing to serve it to members of a Claude Enterprise organization are write operations in the Plugins API, as are changing installation settings and deleting plugins, even ones that are a member's personal plugin. An Enterprise Admin API key performs them with `write:plugins`. Downloading plugin files or viewing plugins and their settings is granted by `read:plugins`.